**Retrieving one specific version of a Code Artifact**

When a single version of an Artifact is wanted from Anthropic's Compliance API, the request names both the Artifact and the version in its path:

```
GET /v1/compliance/apps/code/artifacts/{artifact_id}/versions/{version_id}
```

That version's content comes back as the response body itself, streamed in chunks, and the response carries no `Content-Length`. The endpoint that does this is called Download Code Artifact Version Content.